**Connect storage** is the Claude Console dialog box that provides the file for setting up an Amazon S3 customer-held bucket for Enterprise Frontier Safeguards (EFS). The customer runs only the file from its Create in AWS step. The commands in that step already include two values: the platform's organization ID and the customer's user profile ID. The copies of the setup files in Anthropic's documentation are for review and are no substitute.